No step in Claude is required when the material behind your encryption key is refreshed, provided that it remains the same key. The timing is yours to set, and the work takes place in your key management service (KMS). Earlier key versions should stay enabled once a new version exists. This operation is key rotation for Claude's customer-managed encryption keys (CMEK), and it differs from switching to another key, which a workspace or organization can't do.